Product lookups are covered by `get-product`, `get-products` and `get-product-variants`, while `get-inventory` and `get-location` concern stock and locations. Customer records have `get-customer` and `get-customers`. The remaining tools in this group, for exceptions and configuration, are `get-exception`, `get-automation`, `get-integration`, `get-schema-mappings` and `get-schema-mapping-context`. All twelve are listed for the Pipe17 connector, through which Claude reads a user's Pipe17 account.